Wraps, unwraps, and other operations Anthropic performs with your key can be recorded in your cloud's audit log. A change to how customer-managed encryption keys (CMEK) are configured is a different kind of event and surfaces on Anthropic's side. Look for it in the Compliance API Activity Feed, keeping in mind that this feed does not list key operations.